**So I fixed one typo in our Claude Desktop announcement, and suddenly everybody who had already closed it saw it again. I assumed dismissed meant dismissed. What happened?**

Your announcement has no `id`. In Claude Desktop on 3P, an `organizationAnnouncement` (since 5.1231.0) without an `id` is shown again whenever its `title` or `body` changes, and a typo fix is such a change.

Add the optional `id` string to control this. With an `id` set, people who closed the message see it again only when the `id` changes. You can then edit the wording freely and change the `id` when you want everyone to read a new message.

```json
{
  "organizationAnnouncement": {
    "id": "training-1",
    "title": "Training session",
    "body": "Sign-up is open."
  }
}
```